A greeting-card company's developer wants her intranet widget to use the same words administrators see on the Security posture page. She capitalizes each control's `rating` from the Compliance API's Security posture results and calls that the label. Two rows come out different.

The first mismatch is `status` `attestation_not_enabled`, a manual control that nobody can attest to. The API rates it `not_attested`, while the page shows Descriptive. Mapping that status to "Descriptive" fixes the row.

The second is harder. When an automatic control's check fails and a Completed attestation (a person's sign-off) is in effect, the API returns `status` and `rating` `failed`, but the page shows Passed. The response never shows that attestation, so the entry alone does not reveal the case. The Activity Feed records attestations of the kinds this response omits, which is where she can look for the sign-off.